`claude-mythos-preview` was deprecated on June 9, 2026, and its retirement date is still to be announced. The other Claude model in the Deprecated state (functional but no longer recommended) is `claude-opus-4-5-20251101`, deprecated on November 23, 2026, with retirement set for January 22, 2027. On Microsoft Foundry, Claude Opus 4.5 retires on February 22, 2027 for Azure subscriptions that sent it requests before January 22, 2027. Partner-operated platforms set their own dates.